**Reference card: where Claude's refusal troubleshooting applies, and the first check to run**

A refusal is a request that Claude declined, and fallback is a retry of that request on another model. Anthropic's troubleshooting guidance for refusals and fallback covers the models and platforms below.

**Twelve models**

| Family | Model IDs |
|---|---|
| Fable | `claude-fable-5-2`, `claude-fable-5-1`, `claude-fable-5` |
| Mythos | `claude-mythos-5-2`, `claude-mythos-5-1`, `claude-mythos-5` |
| Opus | `claude-opus-5-6`, `claude-opus-5-5`, `claude-opus-5` |
| Sonnet | `claude-sonnet-5-6`, `claude-sonnet-5-5` |
| Haiku | `claude-haiku-5-5` |

**Seven platforms, each listed as stable**

- Claude API
- Claude Platform on AWS
- Amazon Bedrock
- Amazon Bedrock (bedrock-runtime)
- Claude Models on Google Cloud (Anthropic managed)
- Claude Models on Google Cloud (Google managed)
- Microsoft Foundry

**The first check: `stop_reason`**

Error handling won't catch a refusal, because none is raised. The signal is `stop_reason` with the value `refusal`.

| Request type | How a refusal is reported | What to do |
|---|---|---|
| Single request | 200 response | Check `stop_reason` |
| Batch request | Result type `succeeded` | Check `stop_reason` on each succeeded result |

The batch row explains a confusing symptom. A batch can show no errors while some results have no answer, since refused requests share a result type with answered ones. After finding them through `stop_reason`, collect those requests and resend them.